New to a team that builds booking software, a junior developer keeps seeing work handed between differently named agents and wants to know which one is responsible for which part. The team uses Harness Loop by Thinh Le, a Claude marketplace plugin whose five role agents each own one stage of its five-stage process. The designer owns stage 1, UI design. The architect owns stage 2, technical design. Stage 3, writing the code, belongs to the builder, and several builders can run in parallel, one per area. The reviewer owns stage 4, review, and the verifier owns stage 5, verification. With that mapping, he knows that a question about a contract still to be settled goes to the architect, while a finished change set goes to the reviewer and then the verifier.